**Q: Okay, I'm pretty new to Linux and I finally got the Zoom bot example to compile. How do I actually launch it, and what do I have to pass in?**

Two steps, both from the `bin` directory. In the partner-built Zoom plugin's Video SDK Linux session-join example (from Anthropic's knowledge-work-plugins repository), you first add the SDK library directory to `LD_LIBRARY_PATH`, the library search path. Then you start `ZoomVideoSDKBot` with three arguments in order: a session name, a user name and a JWT token, which is the signed token generated from your SDK credentials.

```bash
JWT_TOKEN="your.jwt.token.here"
export LD_LIBRARY_PATH=$LD_LIBRARY_PATH:../lib/zoom_video_sdk
./ZoomVideoSDKBot "test-session" "Linux Bot" "$JWT_TOKEN"
```

Replace the placeholder with a token you generated. Here `test-session` is the session name and `Linux Bot` is the user name.